A sales engineer reviewing a quote wants assurance that the price did not come from an outdated list of operations. In Anthropic's Claude for Manufacturing plugin, a routing is the operation list for one revision of a part, and the data-consolidate skill flags one that was written for a revision other than the one being quoted or current. That routing stays on the `routings` tab, marked `revision_mismatch`. The `quote-build` skill shows it as superseded and never prices from it. A routing that carries no revision at all is handled differently: it is not a mismatch, but it is not a match either. It is reported as revision-unknown and never assumed current, and `quote-build` may use it only with that label on every line it touches.